The `prompts/` folder of Anthropic's Clinical Trial Forecast skill contains prompts that name particular tools: connectors called `clinical_trials`, `pubmed`, `biorxiv`, `chembl` and `fda`, and tools called `WebSearch` and `web_fetch`. A given task may have none of them, so the skill tells sub-agents to map each name onto what they are allowed to use. `WebSearch` means `web_search` if allowed, `web_fetch` is used if allowed, and the `biorxiv`, `chembl` and `fda` connectors are used only if allowed. Any other named tool that is missing or not permitted is skipped.